**Q: Is Claude Opus 5 usable as a code reviewer, or will it bury us in false alarms? Also, do reviews need a high effort setting?**

Claude Opus 5 reviews code with high precision and high recall. In practice, it finds real bugs at a high rate per pass, and the additional findings it raises are mostly real issues rather than false positives.

A high setting isn't required for accuracy. Effort is the parameter that controls how much the model thinks, and Claude Opus 5's review accuracy holds at lower effort settings. That supports a two-stage workflow: run a fast pass at review time, then a more thorough pass later.